Who handles a refused Claude request, the server or the Ruby SDK? That depends on the provider. If it supports server-side fallback, the request includes the beta `fallbacks` parameter and the server takes care of it. If it does not, the request omits `fallbacks`, and the Anthropic Ruby SDK retries on its own through `Anthropic::BetaRefusalFallbackMiddleware`.

```ruby
# SDK-side retries; provider_model_id is the provider's own model ID
client = Anthropic::Client.new(
  middleware: [Anthropic::BetaRefusalFallbackMiddleware.new([{model: provider_model_id}])]
)
state = Anthropic::BetaFallbackState.new # one per conversation

client.beta.messages.create(
  model: primary_model_id,
  max_tokens: 16000,
  messages: messages,
  request_options: {fallback_state: state}
)
```